**Which versions do `opus` and `sonnet` mean in Claude Code on my cloud provider?**

*Do the aliases point to the same versions everywhere?*

Almost everywhere. In Claude Code, `opus` gives Opus 5.6 and `sonnet` gives Sonnet 5.6 on the Anthropic API, Claude Platform on AWS, Claude Models on Google Cloud (Anthropic managed), Amazon Bedrock, Google Cloud's Agent Platform and Microsoft Foundry. In Claude apps gateway sessions, the gateway sets both. You can get an earlier version on Bedrock with Mantle or in a region that keeps an older one, under organization restrictions, or with a saved `opus` alias and fast mode on. Use Claude Code v2.1.354 or later with these two models:

```bash
claude update
```